**A CI health summary for an on-call engineer**

An on-call engineer wants a short report on recent CI runs: their status and trigger, which jobs or tests fail and how severely, worrying patterns in passing runs such as long duration or flaky history, and next actions ranked critical, high, medium or low. A Python agent on the Claude Agent SDK, using `claude-opus-5-5` and GitHub's Model Context Protocol (MCP) server in Docker, is prompted for exactly these items in a Claude Cookbook notebook from September 12, 2025. The example repository is facebook/react, and the notebook is titled "The observability agent".